The Meeting SDK Android Guide ends its five-step practical guidance with observability. Its fifth step reads: "Add observability for meeting status and SDK callback failures." This follows the steps on initializing and authenticating the Zoom Meeting SDK, joining in the default UI, adding feature flags/settings and error handling, and moving to custom UI only for required UX control. The guide is part of the partner-built Zoom plugin for Claude in the GitHub repository anthropics/knowledge-work-plugins.